**Giving one chat, task, or Code session its own header value**

An administrator of Claude Desktop on 3P (third-party mode) who wants a header value specific to a single chat, task, or Code session will not get it from the custom headers key, `inferenceCustomHeaders`. The credential helper script set in `inferenceCredentialHelper` is no solution either: it suits tokens and values that differ per user, but it cannot assign a value per session. What can supply a session-level header value is a tag in `usageTags`.